**Skipping the separate send after creating a session**

Creating a session and then sending its first message through `client.beta.sessions.events.send` (Python and TypeScript) takes two requests. The Claude Managed Agents beta can fold them into one: CreateSession takes up to 50 events and starts the agent loop as part of creation. No partial acceptance happens, because these events are validated all-or-nothing. Only `user.message` and `user.define_outcome` qualify. The optional field that carries them is `initial_events`.